**`phone:write:common_area` and activation codes**

`phone:write:common_area` is a Zoom Phone granular OAuth scope that covers two endpoints in the granular scopes reference of the partner-built Zoom plugin in anthropics/knowledge-work-plugins: "Add a common area" and "Generate activation codes for common areas". Listing those codes is a separate matter, since "List activation codes" has its own read scope.

```
# Add a common area / Generate activation codes for common areas
phone:write:common_area:admin
phone:write:common_area:master

# List activation codes
phone:read:list_common_area_activation_codes:admin
phone:read:list_common_area_activation_codes:master
```